Hannah inherited an older integration at a logistics software company. Her new code looks for the customer's database key inside a nested details object and crashes, because the response has no such object.

The cause is probably the beta header that the integration sends to the Claude API's user profiles endpoint, `POST /v1/user_profiles`. Under the legacy `user-profiles-2026-03-24` and `user-profiles-2026-08-18` headers, the returned `BetaUserProfile` has no `external_user_details`, the object that holds what a platform states about its customer.

Both legacy headers serve `reference_id`, the platform's own reference for the entity, as a top-level `external_id`. The `user-profiles-2026-08-18` header also serves `onboarded_at`, the account opening time, as `external_user_onboarded_at`. While a legacy header remains, Hannah should read those top-level names. Requests follow the same split: the legacy headers don't accept `external_user_details` in the body.